A florist's ordering agent exists as a Go server and a C# back-office tool, both on the Claude API's beta message types. Each has a generic function that sets two optional settings, `ClearAt` and `OutputConfig`, on whichever message it receives. After the upgrades for API version `2026-10-21`, the general message type no longer accepts either setting.

`BetaMessageParam` is now a union with one type for each role, and the two settings belong to the system role. In Go SDK v2, `ClearAt` and `OutputConfig` moved from `BetaMessageParam` to `BetaSystemMessageParam`. In the C# `Anthropic` package v13, they exist on `BetaSystemMessageParam` only. Both functions should therefore build or accept that type, and stop setting the values on user and assistant messages.

Go needs one more edit. The `BetaMessageParamClearAt` type and its constants were renamed, and their names now start with `BetaSystemMessageParamClearAt`.